# Worked Example: Coloring a React Front End and an Express API

Suppose a developer uses the code-map template of Anthropic's Playground plugin to diagram an application with a React interface and an Express server. A code map draws each component as a node on an SVG canvas and groups nodes into layers. Two of the template's example topics fit this application. A React component tree shows components, hooks, context and state, and an API architecture map shows routes, middleware, controllers and models.

**Front-end nodes.** The template's light-theme palette sets one node fill for each of six layers: Client/UI, Server/API, SDK/Core, Agent/Logic, Data and External. React components, hooks and pages belong to Client/UI, whose fill is #dbeafe (blue-100). The template's own sample node uses that color:

```javascript
const nodes = [
  { id: 'api-client', label: 'API Client', subtitle: 'src/api/client.ts',
    x: 100, y: 50, w: 140, h: 45, layer: 'client', color: '#dbeafe' },
  // ...
];
```

Here `label` is the node's title, `subtitle` holds the file path, and `color` holds the fill.

**Server nodes.** Express routes, middleware and handlers fall under Server/API, filled with #fef3c7 (amber-100). A component such as Auth Middleware at src/middleware/auth.ts is middleware, so its `color` would be that amber value.

**Placement.** The template groups layers into horizontal bands by Y position, for example y: 30-80 for Client and y: 130-180 for Server. The sample node's `y: 50` sits in the Client band. On the finished canvas, blue React nodes run in one band and amber Express nodes in another.